**Questions and Answers for Members: Working in Unified Claude**

*What is Unified Claude?*
It is Anthropic's single experience for chat and Cowork, offered to Claude Enterprise organizations.

*Where can a member use it?*
Unified Claude is available to Claude Enterprise organizations on web, on desktop, and on mobile.

*Does a member have to decide between chat and Cowork first?*
No. Once an organization has Unified Claude on, its members start a task without picking one or the other.

*How does a conversation begin, then?*
Each one begins as a chat, whatever the task turns out to involve.

*What happens when the task needs code or files?*
Claude continues the task in a cloud sandbox that Anthropic manages. A member who opens a chat and then asks for something that requires files, for example, sees Claude carry on with that work in the sandbox, with no earlier choice of Cowork needed.

*Will every Claude Enterprise organization move to it?*
No. Three kinds of organization remain on the setup they already have: those with zero data retention for Claude Code, those with HIPAA, and those with customer-managed keys. Members of these organizations keep their current setup instead of Unified Claude.